**Why `usage` reflects just one request after several refusal retries**

Say a non-streaming Claude call is refused twice and answered on the third request. The returned message reports `usage` for that third request and begins with two `fallback` blocks, one marking each handover. In PHP, a handover gets its block only if the retry carried a credit token. Had the list ended on a refusal, that final refusal would have come back unmodified. The beta client-side refusal fallback middleware in the Claude SDKs assembles responses this way.